Submissions bound up 40%, quoted submissions up 30% and time-to-quote down 55%: these three figures appear among the results in "Reinventing commercial underwriting," Anthropic's customer case study on the insurer AIG. They are dated as of March 31, 2026. They do not describe the whole company but one part of it, AIG Lexington's Middle Market Property business.